**Q: I came across BILL while browsing the Claude marketplace. What does hooking it up to Claude actually get me?**

BILL is listed in the Claude marketplace at claude.com/marketplace/plugins/bill, under the tagline "Finance answers, where you are". The listing says that connecting BILL to Claude gives you instant visibility into three areas of your company's finances: payables, receivables and spend. In practice, that means Claude can reach records such as bills and payments, invoices, and card transactions held in BILL. The marketplace page carries an "Add to Claude" button that opens in a new tab.